Telling a user that their agent is waiting requires the session's details, and a Claude Managed Agents (beta) webhook carries the event type and ID rather than the full object. So the Python handler loads the session first, passes it to application code (`notify_user` below), and then acknowledges. An empty 204 does that, and every other `2xx` code is equally valid. With `event` as the verified event and `client` as an `anthropic.Anthropic()` instance, the call is `client.beta.sessions.retrieve(event.data.id)`, made for the type `session.status_idled`.

```python
if event.data.type == "session.status_idled":
    idle_session = client.beta.sessions.retrieve(event.data.id)
    notify_user(idle_session)
return "", 204
```